Part 4 of the cold-start-interview skill, titled "Governance and escalation," takes about 2 minutes. The skill belongs to the ai-governance-legal plugin in Anthropic's claude-for-legal repository, and it runs the setup interview that learns how a company handles AI governance. Part 4 opens with the team. Claude is told to ask how many people work on AI governance, and whether a dedicated AI ethics or responsible AI function exists or the work sits in legal, privacy or security. Two ownership questions follow: whether legal, procurement or IT owns the relationship with AI vendors, and whether a CISO, CPO or equivalent owns AI risk.